# How to put an image and text in a deployment's initial message

The `anthropic_beta_deployment` resource of the Anthropic Terraform provider (a public beta) describes a deployment, which is a configured instance of an agent. Its `initial_events` are sent to each session immediately after creation, and a `user_message` event carries a list of content blocks. These steps cover text blocks and image blocks.

**1. Write the text.** A text block keeps its content in a nested `text` string, so the word appears twice: `text = { text = "..." }`.

**2. Choose where the image comes from.** An image block has one attribute, the optional `source`, which describes the image data. It comes in three forms:

- `base64` carries the image inside the configuration. It takes `data`, the Base64-encoded image data, and `media_type`, the MIME type of the image, for example "image/png", "image/jpeg", "image/gif" or "image/webp".
- `file` takes `file_id`, the ID of a previously uploaded file.
- `url` takes a nested `url` string, the URL of the image to fetch.

**3. Combine the blocks in `content`.** The values in angle brackets are placeholders.

```terraform
initial_events = [
  {
    user_message = {
      content = [
        {
          text = { text = "Describe this image." }
        },
        {
          image = {
            source = {
              base64 = {
                data       = "<base64-data>"
                media_type = "image/png"
              }
            }
          }
        },
      ]
    }
  },
]
```

To use another form, change the `source` value to `{ file = { file_id = "<file_id>" } }` for an earlier upload, or to `{ url = { url = "<image-url>" } }` for an image to be fetched.